Several of Ms. Delgado's fourth graders struggle with the science article she chose, and she wonders whether a lesson plan should swap in an easier version for them. Anthropic's `k12-lesson-plan-creation` skill rules that out. Its ELA guidance sets three non-negotiables for lessons in grades 3–5.

The first is complex text for all students. Access is scaffolded through re-reading, discussion and vocabulary, "never an easier substitute." The second is text-dependent questions only. The third is writing before speaking in every discussion.

Under these rules, Ms. Delgado's whole class keeps the original article. Her struggling readers get into it by reading it again, talking it through and studying its target words. The questions all depend on the article itself, and each student writes a response before the discussion opens.